**Telling whether a deployment run succeeded**

Each run of a Managed Agents deployment (beta on the Claude API) either created a session or failed to, and its record never shows both outcomes or neither. Checking one field is therefore enough. A run that created its session has a populated `session_id` and a null `error`. When creation failed, the pattern reverses, as in this excerpt of a record from `GET /v1/deployment_runs`:

```json
{
  "session_id": null,
  "error": {
    "type": "environment_archived_error",
    "message": "message"
  }
}
```